**How a trial decides it met its objective**

Concluding that "the study wins", meaning that it met its objective, rests on one kind of measurement. In Phase 2 and 3 trials, that measurement often serves a primary objective of demonstrating effectiveness. It is called the primary endpoint, and `FDA-Clinical-Protocol-Template.md` in the anthropics/healthcare clinical-trial-protocol skill tells protocol authors to specify it clearly and to define its importance and its role in analyzing and interpreting the study results.